**Why "please continue" does not wake the agent**

A real-estate listing generator has stalled at its spending limit. The developer's retry loop tries to nudge it awake, first with a "please continue" message and then with a stop command, and neither gets it moving.

In Claude Managed Agents, no event resumes a session that is paused at its budget cap (`stop_reason: budget_reached`). A `user.message` there gets a 400, and a `user.interrupt` is accepted and ignored. The other settle events, such as `user.tool_confirmation`, are accepted but do not lift the pause either.

What works is updating the session's budget: set it above the consumed list cost, or remove it with `"budget": null`. An accepted update resumes the paused work automatically, so the retry loop can be replaced by one budget update with no follow-up message.